Timing a Claude API application can involve billed runs, so spending is gated on consent. A user can give that consent in advance by stating a budget: runs that fit within the amount are covered, and anything past it needs a new yes. Saying yes to a handoff into a related workflow of the claude-api skill begins that workflow but does not pre-approve its paid runs or sign-offs. These spending rules hold throughout `/claude-api latency-optimize`.